**Keeping a Slack channel on one credential for a host in Claude Tag**

An admin who wants Claude to use a single credential for a host in one Slack channel can't rely on precedence alone. In Claude Tag, a credential may be limited to some paths or HTTP methods. Requests outside those limits go to the next credential that covers them, such as one inherited from the workspace or from **Slack**, the scope that reaches all connected workspaces. The fix is placement: leave that host's credentials off the wider scopes and attach them only at the channel's own scope.